**`._request_id` and `request_id` in the Anthropic Python SDK**

`._request_id` is a property on object responses in the Anthropic Python SDK that exposes the ID of the request. It was added in version 0.40.0 on 2024-11-28. Streaming received its own `request_id` getter in version 0.44.0 on 2025-01-21. Before either of these, version 0.31.0 (2024-07-10) had made the request-id header more accessible.

```python
response._request_id  # on object responses, since 0.40.0
```